**Q: Stats abbreviations in the clinical trial protocol skill's example list: which ones, and expanded how?**

For analysis methods, the example list in Step 4 of Anthropic's clinical trial protocol skill (life-sciences GitHub repository) gives ANCOVA as Analysis of Covariance and MMRM as Mixed Model for Repeated Measures. ITT is Intent-to-Treat and PP is Per-Protocol.

HR is expanded as Hazard Ratio, OR as Odds Ratio, and CI as Confidence Interval. Two design terms are there as well: PRO stands for Patient-Reported Outcome, and SoA, written with a lowercase "o", stands for Schedule of Activities. Claude treats these as examples and is instructed to produce a full alphabetical list covering whichever abbreviations the specific protocol uses.